A communications editor sees that charts from Claude all use the same typeface and asks whether it can match the newsletter's lettering instead. In the graphing skill of the claude-tag-data-viz plugin (anthropics/claude-tag-plugins), the chart font defaults to Inter. It changes in only two cases: when the user names a typeface, or when the destination has a documented brand font. So the editor can name the typeface she wants, or the newsletter's documented brand font can serve as the reason to switch. Without either, Inter stays. The chartkit functions `theme(bg, font)` for matplotlib charts and `write_html(out, data, component_js, title, bg, font)` for interactive pages both take a `font` argument.